**Q: `context_management: Extra inputs are not permitted`, through a gateway. Does Claude Code retry?**

On v2.1.304 or later, yes. When the upstream provider behind an LLM gateway rejects the `context_management` body field or its `anthropic-beta` header value, Claude Code sends the request once more without them. Later requests in the same conversation omit them too, until the conversation ends or Claude Code rebuilds its prompt, such as when the main conversation compacts.

Claude Code identifies the rejection by its message, and the text you quoted is one that it recognizes, so the gateway should forward the error body unmodified. Before v2.1.304, Claude Code didn't retry this rejection. The error is common when a gateway accepts Anthropic-format requests but forwards them to Amazon Bedrock.